# Worked Example: Tracking One Call Through Zoom Smart Embed Events

Suppose a developer wants to keep one record per phone call from the events that Zoom Smart Embed emits. The Smart Embed Event Contract, part of the phone skill in the Zoom plugin for Claude, supplies the event names and field notes used here.

**The events to expect.** The contract lists seven call-related types. Three are named for the state of the call: `zp-call-ringing-event`, `zp-call-connected-event` and `zp-call-ended-event`. Two are named for something finishing: `zp-call-log-completed-event` and `zp-call-recording-completed-event`. The last two are `zp-call-voicemail-received-event` and `zp-ai-call-summary-event`.

**Accepting an event.** Before touching the record, the handler applies the contract's security check and confirms that `event.origin === https://applications.zoom.us`.

**Opening the record.** According to the contract, `callId` shows up early in the call lifecycle. The developer therefore chooses `callId` as the value under which a new record is created.

**Completing the record.** The second identifier, `callLogId`, appears in completion-oriented events. The developer leaves that slot empty when the record is opened and fills it once an event that carries the value arrives. A design that required `callLogId` at creation time would be relying on a field that the contract places only in completion-oriented events.

**Handling a repeat.** If the same event reaches the handler twice, the record should not change twice. The contract says that `event.id` can serve for deduplication (dropping duplicates) and idempotency (making repeated processing harmless), so the developer stores each processed `event.id` and ignores one that has already been seen.

Three identifiers end up with separate jobs in this design: `callId` opens the record, `callLogId` is added at completion, and `event.id` screens out duplicates.